# Decision guide: which Claude Code version fixes my agent view symptom?

Agent view (`claude agents`) is Claude Code's research-preview screen for background sessions, and its behavior differs between versions. Match your symptom to the earliest version that changed it.

**You installed with npm on macOS and see `Error: claude native binary not installed.` during a self-update.** You need v2.1.257. It made the background service's start wait for the install, where older versions ran the placeholder that npm puts down while replacing the binary.

**Messages from another session land in a terminal you already moved a conversation out of.** You need v2.1.260. Before it, a session that had messaged the conversation earlier kept delivering to the old terminal, which could also stay listed as a second interactive session under the conversation's name. The release listed the conversation once in other sessions' agent listing, as its background session, and stopped their messages from reaching that terminal.

**Every delete ends in `worktree has commits that are not pushed anywhere`.** On versions before v2.1.260, push the commits or remove the worktree by hand. Version 2.1.260 put the branch name and the count of unpushed commits in the refusal and made a repeated delete go through. That second delete discards the worktree and its commits.

**Tapping `←` steadily never switches screens.** You need v2.1.268. After `Press ← again to open agents` appears (`Press ← again to go back to agents` when attached to a session), that release made the first press arriving at least a second later switch, regardless of quicker presses ignored in between. On older versions each ignored press restarted the wait, so pause for over a second and press again.